A team that delegates work to Claude in Slack may want to put a cap on what it spends. That control exists as a spend limit, and claude.com publishes instructions for setting one. The spend limit is a feature of Claude Tag, the Anthropic product through which team members tag Claude in their Slack workspace and hand it shared work.